**`callTool` under SEP-1686 (Tasks)**

`client.callTool(params, CallToolResultSchema)` keeps working under SEP-1686, the Model Context Protocol (MCP) tasks proposal created 2025-10-20, because the design doesn't alter basic request semantics. In the proposal's non-normative TypeScript-style pseudocode, written against the v1 SDKs, `callTool` is refactored to call the new `beginCallTool` method and return `request.result()`:

```typescript
async callTool<TResult>(
  params: CallToolRequest['params'],
  resultSchema: Schema<TResult>,
) {
  const request = await this.beginCallTool(params, resultSchema);
  return request.result();
}
```

SEP-1686 is a historical record of the experimental tasks feature in the `2025-11-25` specification.